**I keep hearing that Claude Code can spread one big job over a whole crowd of agents. What is that feature called, and how do I see what it's doing?**

The feature is called dynamic workflows, and it arrived in Claude Code 2.1.154. You ask Claude to create a workflow, and it then orchestrates the work across tens to hundreds of agents running in the background. The changelog presents it as a way to take on larger, more complex tasks. To look at your runs, use this slash command inside Claude Code:

```
/workflows
```